**Decision guide: which Claude Cowork feature fits an engineering task?**

**You want help across several engineering workflows.** Add the Engineering plugin. Its scope includes standups, code review, architecture decisions, incident response, and technical documentation. It can work with the tools you already use, and it also works standalone.

**You need to report what you've been doing.** Use `/standup`, the plugin's skill that generates a standup update from recent activity.

**You are handling an incident or writing it up.** Use `/incident-response`, also from the Engineering plugin. It covers triage, communication, and the postmortem, and it comes structured to go through an incident channel and reconstruct the timeline.

**You need a postmortem, but plugins are admin-managed and this one isn't available yet.** Go ahead without it and write a prompt directly. Drafting a postmortem in Claude Cowork does not depend on the plugin.

**You want drafts to appear without anyone starting them.** Create a scheduled task, either by asking Claude or by opening Scheduled in the sidebar. For postmortems, this puts a first draft in place before the review meeting is scheduled. An example request:

```
Set up a scheduled task for every weekday at 6pm: check PagerDuty for incidents resolved in the last 24 hours, run /incident-response on each one, and write the draft to Incidents/<incident-id>/incident-response-draft.md.
```

This task, shown as "Postmortem first draft" once active, finds incidents resolved in the last 24 hours, runs the skill against the channel and timeline, and saves each draft to the incident's folder.